**Q: How long until someone responds to what I submit on Claude Cookbooks?**

It depends on what you submitted. The issue guidelines in the anthropics/claude-cookbooks repository (`.github/ISSUE_GUIDELINES.md`) set expectations by type. Maintainers aim to triage bug reports within a few days, and triage there means labeling and categorizing the issue. Proposals for new cookbooks are reviewed periodically, and complex proposals may take longer. If you have a question, the guidelines suggest considering Discord for faster community responses. For pull requests (PRs), the review process is described in the repository's CONTRIBUTING.md file. The bug-report timing is stated as an aim: "We aim to triage within a few days."